**Q: What stops the agent in the Long-Horizon Coding Agent Demo from simply declaring that its tests passed?**

A: According to the archived demo's ONBOARDING.md guide, the agent cannot self-report passing tests, because `_validate_test_result_modification()` in `src/security.py` enforces a sequence. The agent must first run a test runner, either Playwright or `backend-verify.cjs`, which writes artifacts to `screenshots/`. It must then `Read` those artifact files, and `track_screenshot_read()` tracks the reads. Only after that can it use the Edit tool to mark the test as passing in `tests.json`.

An attempt to mark a test passing without reading the screenshot gets a deny response with an explanation from the hook. The repository's README advises reviewing these test-verification gates against your own threat model before deploying to an account with real workloads or data.